After rolling out a new internal assistant, a change-management consultant worries that people will try it once and forget it. She looks for an example of a company tool whose use kept climbing after launch. Block, the company behind Square, Cash App and Afterpay, reported such a pattern in Anthropic's case study. Adoption of codename goose, Block's open source AI agent running internally on Claude in Databricks, doubled in just one month. User engagement increased 40-50% weekly. The case study gives the reason for that growth: employees kept discovering new use cases for the agent. The two numbers measure different things, so she should cite them separately. The doubling in one month is about adoption, while the 40-50% weekly increase is about user engagement, and both are Block's own reported figures.